# Why Claude Code can be slow on WSL

If Claude Code, Anthropic's coding agent, feels sluggish on WSL (Windows Subsystem for Linux), look at where the repository is stored. A repo kept in WSL's own filesystem, somewhere under `~/`, is dramatically faster to work with than one kept among Windows files. The remedy is therefore to relocate the project to `~/`. The slow location is recognizable by its path prefix, `/mnt/c/`, which is a known penalty for file reads.